When reviewers and linguists have a quality question or an issue with a string, it needs to be raised, tracked and then resolved. Those three steps can be carried out from an AI assistant, along with searching, tagging and reviewing strings across projects. The Claude marketplace listing attributes both sets of actions to the Smartling MCP server, the plugin for the Smartling translation management platform.